An admin page at a concert hall's box office software team has a "Save" button for Claude's GitHub access. After saving, the page makes a second request to redraw both columns, writable and read-only, because the developer assumed a save echoes only what was submitted.

The save response already holds both columns. The page manages a Claude Tag Bundle, which grants Claude repository access wherever it is attached in Slack, through the Claude Tag API, a beta limited to Claude Enterprise organizations. An update returns a `bundle_repositories` object with the `bundle_id` and both lists, even when the request sent only one. Sending just the write list, with `acme/web` added, returns:

```json
{
  "type": "bundle_repositories",
  "bundle_id": "capp_011CZkZjLP1cWxj5EtMmdgbq",
  "repositories": ["acme-labs/*", "acme/api", "acme/web"],
  "read_only_repositories": ["acme/docs"]
}
```

The untouched read-only list, containing `acme/docs`, arrives next to the changed one, so the page can redraw from this object.